Whether a trade study's result holds up under different criterion weights is a question with two possible answers: it is stable, or it is fragile and flips at some particular weighting. In the second case that weighting has to be stated. One of these answers must be given in every decision memo, with no exceptions, under the trade-study-report skill of the Claude for Manufacturing plugin, which calls it the sensitivity finding and bases it on `sensitivity-analysis.md`.